Oluwaseun builds a race-timing product for marathons. Its agent runs a command-line tool that posts results to a hosting service, and so far he has pasted the service's token into a file inside the sandbox. He wants the commands to keep working without the token sitting there.

Self-hosted Claude Managed Agents handles this with an environment variable credential. The sandbox receives only a placeholder for the secret. When a request leaves for one of the hosts that the credential lists, the egress gateway swaps in the real value.

That gateway is `cma-egress`, a proxy in the release archive that sits between the sandboxes and the internet. It starts out off, and his server won't accept an environment variable credential until it's on. So Oluwaseun turns on the gateway first, on either the Docker Compose stack or Kubernetes, and creates the credential afterward.